A migration planner scoping a Python-to-TypeScript job kept running into types with no direct counterpart in the target language and had no rule for them. The run1-toml difference report from Anthropic's code-migration-kit-with-claude-code repository measured how much that gap cost in a port of toml 0.10.2's encoder. Translation A, the rulebook-guided port, held nine SILENCE markers, each flagging a question the rulebook or inventory left unanswered. Three of the nine traced to this one missing row.

Amendment 9 proposed a no-analog-types scope row. Decimal, numpy scalars and pathlib would each get an explicit disposition: either drop the type with a shim class preserved, or provide a typed extension point. Translation A had kept `TomlNumpyEncoder` and `TomlPathlibEncoder` as documented shims, while the scratch port dropped both encoders.